Copy Any Design, WeInc's plugin in the Claude marketplace, is used by asking Claude in plain language. Its listing offers five sample requests: "Copy this website's design for my bakery", "Screenshot to website", "Make it closer to the original", "Use my own photos" and "Rebuild my website on WeInc".